**Q: I came across something called iManage Work while browsing add-ons for Claude. What is it supposed to do?**

iManage Work has an entry in the Claude marketplace at claude.com/marketplace/plugins/imanage, where its tagline reads "Governed knowledge. AI ready." The product described there is the iManage Work Connector for MCP, and MCP is the open protocol that the connector uses. According to that listing, the connector securely connects governed iManage content to Claude. The page carries an "Add to Claude" link and names the tools that the connector provides, which include `search`, `fetch` and `download_document`.